To keep later answers brief, the developer of a film-festival schedule guide plans a generous output limit for the first reply and a smaller one for follow-ups, and intends to drop the caching setting after turn one. On a message thread (the beta Messages API feature that stores a conversation server-side, header `message-threads-2026-08-12`), a hand-sent continue request has to repeat the fixed fields of the create request that opened the thread.

The Python pattern for sending `thread` by hand uses one unchanging trio:

```python
model="claude-opus-5-6", max_tokens=16000, cache_control={"type": "ephemeral"}
```

Those three arguments appear identically on the create call, the continue call and the fallback call that uses no thread. `cache_control` sits at the top level of the request, and it still matters because a thread caches nothing on its own. Brevity belongs in the festival guide's `system` prompt, which is sent at creation and left off continue requests.